**Which placeholders can an MCP Inspector load test fill in?**

*Need unique IDs and random numbers per call. List, please.*

There are four, each substituted per call in a `--load` run of the MCP Inspector:

| Placeholder | Value |
| - | - |
| `{{seq}}` | The call's number in start order, counting from `1` |
| `{{worker}}` | The index of the worker making the call, counting from `0` |
| `{{uuid}}` | A fresh random v4 UUID |
| `{{rand:<min>-<max>}}` | A random integer from `min` to `max`, both ends included |

For unique IDs use `{{seq}}` or `{{uuid}}`, and for random numbers write something like `{{rand:1-50}}`. Bounds that are reversed, as in `{{rand:50-1}}`, or out of range make the run exit `1` with `load_args_invalid` before anything connects.